# Case study: one day of approvals under Claude Code 2.1.300

This scenario follows a developer, Ines, through five changes dated October 14, 2026, when Claude Code 2.1.300 shipped. Each concerned who got asked before something happened.

In the morning Ines asked Claude in Slack for a connector action that needed her approval. Claude Tag had added a private card for this, so Claude asked instead of refusing. The card appeared in the thread with Allow once and Deny, and her colleagues could see only that Claude was waiting on her.

Later she prepared a mod for sharing with the built-in `plugin-authoring` skill. Claude scanned the mod's files for keys before opening any of them. One folder sat outside the project, and Claude asked her before scanning it.

A background session of hers had carried a workflow along. The session resumed that workflow through the Workflow tool's approval; it did not run it from the handoff file as earlier versions had.

In a Cowork cloud session, her `PermissionRequest` hook returned an allow that included a `setMode` update. The `setMode` part was ignored, while the remainder of the approval applied.

Finally she finished some work with the `claude-api` skill that involved Managed Agents sessions. The skill left those sessions in place, because she had not asked it to archive or delete them.